Leftover objects under `slab/` or `media/` need manual cleanup before you delete the storage destination of a customer-owned Amazon S3 bucket for Enterprise Frontier Safeguards (EFS, in beta) on Claude Platform. Act only when the retention period for the last data sent, plus a few days, has passed. Then delete the remaining objects without a version ID. The prefixes aren't empty while old versions and delete markers remain, so allow the lifecycle rules at least 3 days after each delete to clear them.